Auto mode became a choice for Opus 4.6 and Sonnet 4.6 in Claude Desktop v6.28899.2 (2026-11-19), in third-party (3P) deployments using Bedrock, Vertex AI, Foundry or a Claude apps gateway. People could pick it in Code, and in Cowork where `autoModeEnabled` was `true`. On these two models it wasn't the default. Setting `autoModeEnabled` to `false` ends Auto mode on every model, not just these.